**Two speedup figures for reading stored prompts**

Both 1.9x and 2-10x appeared as speedups in the Claude Cookbook tutorial published August 14, 2024. The 1.9x value was an actual measurement from one single-turn experiment, in which `claude-sonnet-4-5` answered a question about Pride and Prejudice. The 2-10x value was the description given in the summary, and the measured run fell just below its lower end. Each number refers to the same kind of Claude API request: one sent with `cache_control` after the cache already exists, so that it reads from the prompt cache.